An item that was off the shelf shows no sales for that stretch, and counting those days as zero demand would under-order it forever. Anthropic's Small Business plugin therefore treats a stockout as a period when demand was suppressed. The rule belongs to the `inventory-planner` skill, which handles the reorder calculations, and it is one of two such rules that the `restock` skill singles out.